**Q: What do I need in hand before setting up App Attest so my iOS app can call the Claude API?**

Two prerequisites and one project change. You need your Apple Developer Team ID, and you need the admin role in your Claude Console organization. In Xcode, select your app target, open **Signing & Capabilities**, and add the **App Attest** capability.

With those in place you can register the app in the Claude Console, which lets genuine installations of your iOS or macOS app obtain short-lived tokens billed to your workspace. On the code side, apps use App Attest through the Claude for Foundation Models Swift package, which is in beta and requires the OS 27 betas.